**`Agent terminated early due to an API error` in Claude Code**

`Agent terminated early due to an API error` is the failure Claude Code reports, followed by the error detail, when an API error ends a foreground subagent that has no text to hand back. A foreground subagent is one that blocks the main conversation until it completes. The message appears when the subagent produced nothing, or when its only output was tool calls. A subagent that had already written text before a rate limit, overload, or server error is treated differently: the Agent tool returns that partial output, noting that the subagent was cut off and didn't finish its task.